**Serving different bootstrap rules to Word, Excel and PowerPoint**

An administrator may want a rule to apply only when an employee uses Claude in a particular Office application. Anthropic's Python reference server for the Claude in Office `/bootstrap` endpoint supports this, because the add-in sends an `X-Claude-User-Agent` header from which the host is parsed. To limit an entry in `RULES` to Word, Excel or PowerPoint, you scope it with the `"app"` key.

```
"app": "word" | "excel" | "powerpoint"
```